The Contributor License Agreement (CLA) of the Anthropic SDK for Rust is the document, kept as `CLA.md` in the GitHub repository anthropics/anthropic-sdk-rust, that a contributor must sign before Anthropic can accept a contribution. No separate form has to be requested for it: the CLA bot prompts the contributor on their first pull request, and replying to the bot's comment is how the agreement gets signed. The requirement applies one time per contributor.